**Doesn't handing the loop to Anthropic mean giving up control of how my agent behaves?**

The loop moves, but four areas of configuration stay with you in Claude Managed Agents (beta). The system prompt and model use the same fields as in the Messages API and now sit on the agent definition. Custom tools are yours to declare with JSON Schema, and your client runs them when `agent.custom_tool_use` events arrive. Web search and web fetch settings such as `allowed_domains` and `blocked_domains` remain configurable, although `max_uses`, `citations` and `cache_control` are not available. Finally, you choose what context the agent gets, and there are three ways to inject it: the system prompt, file resources, or skills.